The CMakeLists.txt template in the Zoom plugin's `video-sdk/linux` skill builds a Zoom Video SDK bot for Linux. It requires CMake 3.14 and C++17 and locates `glib-2.0` through PkgConfig. `BUILD_RPATH` and `INSTALL_RPATH` both point to `lib/zoom_video_sdk`, and the executable is written to `bin`. The requirements and link step are:

```cmake
cmake_minimum_required(VERSION 3.14)
set(CMAKE_CXX_STANDARD 17)
find_package(PkgConfig REQUIRED)
pkg_check_modules(GLIB REQUIRED glib-2.0)

target_link_libraries(${PROJECT_NAME}
    videosdk
    ${GLIB_LIBRARIES}
    pthread
    Qt5Core Qt5Gui Qt5Network Qt5Qml Qt5Quick
)
```